Seven templates cover common ways to shape a Claude Code slash command in the plugin-dev plugin of Anthropic's claude-plugins-official repository. One analyzes without modifying, one works with git, two handle arguments (a single one or several), one aims at fast execution, one compares files and one gathers context before analysis. The command-development skill lists them under the heading "Key Patterns" in its `simple-commands.md` examples, numbered from Read-Only Analysis as Pattern 1 to Context Gathering as Pattern 7.